A technical lead is building a migration assistant on the Claude Agent SDK. First she wants Claude to study the old codebase and propose an approach. Later, during the migration, she would rather not personally judge every shell command and network request the agent wants to make.

Two permission modes match these phases. In `plan`, the planning mode, Claude explores and plans; some calls in this mode still reach her `canUseTool` approval callback. In `auto`, a model classifier reviews actions such as shell commands and network requests and allows or blocks each one it reviews. Auto mode has its own availability conditions, so she should confirm that it is available for her setup.

In TypeScript she starts with `permissionMode: "plan"` in the `query()` options. After reading the plan, she calls `await q.setPermissionMode("auto")` on the object that `query()` returned.